Which key goes where when you restore a self-hosted Claude Managed Agents backup that is older than your last encryption key rotation? Call the key in use at backup time A and the newest key B. The server needs both in its Secret or `.env` when it starts on the restored database. B is the value of `CMA_STORE__CREDENTIALS_ENCRYPTION_KEY`, and A is the value of `CMA_STORE__CREDENTIALS_ENCRYPTION_KEYS_RETIRING`.

```bash
CMA_STORE__CREDENTIALS_ENCRYPTION_KEY=<B>
CMA_STORE__CREDENTIALS_ENCRYPTION_KEYS_RETIRING=<A>
```